A maintainer inherits a real-estate listing writer whose dependency on the `anthropic` package is pinned to a version number starting with zero. He plans to remove the pin during routine cleanup and wonders whether the code will keep working untouched.

That package is the Anthropic Python SDK, and moving it from a 0.x release to v1 involves breaking changes. They are listed in the v1 migration guide, which is kept in the SDK's GitHub repository, `anthropics/anthropic-sdk-python`.

He reads that list before upgrading, compares each item with the places where the listing writer calls the SDK, and edits whatever is affected. He also checks the interpreter on the deployment machine, since the SDK requires Python 3.10 or later.